No request has failed in weeks, so the developer of a garden-planning chatbot assumes its history handling is sound. The bot calls the Claude API with Claude Sonnet 5.5, re-renders its system prompt between turns, and has never said what should happen when old reasoning stops matching the conversation.

The quiet logs prove little. Preserved thinking compares each replayed `thinking` block with the `system` prompt, `tools` and messages recorded in its `signature`, and the `prefix_mismatch_behavior` field controls the response to a mismatch. Its defaults differ by model and by surface, and an unset field can mean that the check is recorded without being applied. The field should therefore always carry an explicit value: `"error"` to fail the request, or `"drop_block"` as a stopgap that discards reasoning after the edit and keeps serving. While the re-rendered prompt remains unfixed, production should use `"drop_block"`, with `input_transformations` logged.